**Writing a runbook for our on-call rotation. Is there a quick rule for sorting Claude Platform on AWS config errors?**

Sort them by when they occur. Claude Platform on AWS, the Anthropic-operated service reached through AWS, has two distinct failure points. An exception while the SDK client is being constructed means the region or `workspace_id` is missing, and no request was sent. A 403 response means the request reached the server, so look for a wrong `workspace_id` or an IAM action missing from the principal (the AWS identity making the call).

Add one exception to the runbook. The `ant` CLI has no client to construct and doesn't throw on a missing workspace ID, so confirm its setup with `ant auth status`.